A lawyer moves from a payments startup to an advertising technology company and finds that her instincts about which launches to stop no longer match what her new colleagues worry about. She wants an assistant that learns the new company's standards before it judges anything.

Anthropic's product-legal plugin, in the GitHub repository anthropics/claude-for-legal, starts from that problem. Its cold-start-interview skill, the setup conversation that configures the plugin, opens by telling the user: "Product counsel is the practice where legal is closest to the company — it changes the most from place to place." The opening continues: "I need to learn what 'risky' means here before I can tell you whether something is risky." The skill's own example is that a launch blocker at a fintech is an FYI at an ad-tech company. She starts the setup with:

```
/product-legal:cold-start-interview
```